**The 50-row threshold for TRES contact imports**

Fifty rows is the dividing line for whether a TRES Finance contact import is compared with contacts already on file. At or above it, the existing address book is retrieved first; below it, the comparison is left out, since pulling every entry for just a few new contacts would slow things down without need. The threshold is part of Step 4 of tres-import-contacts, the import skill in the TRES Finance plugin for Claude Code.